Thinking and acting across tool calls and subagents takes room, and Claude Opus 4.8 needs plenty of it when the effort parameter (the control for intelligence versus token spend) is set to `xhigh` or `max`. The way to supply that room is a large max output token budget. For those two effort levels, 64k tokens is the recommended initial value, to be adjusted through tuning.